**Acknowledging a queued job from PHP or Java code**

Your tool handler has handed a job to another system, and the outcome is minutes away. Async tools on the Claude Messages API let you acknowledge the call now and send a second `tool_result` once the job ends, provided the wait tool is declared in `tools` and the block has no `is_error`. In PHP, add this argument to `ToolResultBlockParam::with(...)`, where `Status` means `Anthropic\Messages\ToolResultBlockParam\Status`:

```php
status: Status::RUNNING
```

In Java, add this step to the chain that starts with `ToolResultBlockParam.builder()`:

```java
.status(ToolResultBlockParam.Status.RUNNING)
```